Yuki, an Owner of a HIPAA-enabled Claude organization, is enabling research tools and wants the scheduling staff left out of a setting that comes with them.

Setting up Claude Science (beta, not HIPAA eligible) involves turning on **Chat and Cowork unified**, which reaches everyone with a User, Admin or Owner role. Custom roles are how she excludes people. Before turning it on, Yuki gives those members a custom role with the features they need, sets their role to **Custom**, and checks that none of their custom roles includes **Chat and Cowork unified**.

When she turns it on in **Organization settings > Capabilities**, she unchecks any custom roles that shouldn't get it and makes sure the rest include **Chat** and **Code execution and file creation**. Editing a role changes it for everyone who has it, so she considers all its holders first.